Overbuilding is one of two adoption mistakes that Kate Hostetler, Senior Product Marketing Manager at Miro, named in Anthropic's Q&A about Claude Cowork. It is tempting to pile on skills and automations, she said, but the trap is not maintaining them. The result is skills that contradict each other, and skills so long or detailed that you don't actually know what's in them. In Hostetler's words, "That clutter makes Claude less reliable, not more."